**On-call runbook: sorting preserved thinking alerts after a model switch (Claude API)**

Use this when a conversation that replays `thinking` blocks changed models shortly before the alert. A model switch alone never fails the prefix check, the test that the conversation before a block is unchanged. The job is to work out whether the switch brought an edit with it.

**Branch A: `model_binding_mismatch`, with no `pattern` and no header.**
The conversation reached a model that cannot read its earlier thinking, usually through fallback logic, a router or a per-turn model ID. This comes from the model check and is not a history edit.
- Do not trim, rebuild or rewrite the transcript.
- Verify that all models receive the same `messages`. Omitting `role: "system"` messages is correct only for a model that rejects them.
- Hand the ticket to the routing owner as reasoning lost by routing.

**Branch B: `system_rerendered`, `tool_set_changed`, `tool_schema_changed` or `predecessor_missing`.**
Something was edited at the switch and persisted.
- Search for a banner added to the prompt on fallback, or a system prompt keyed to the last model that responded.
- Search for tool lists that vary with the route and for code that filters out thinking at the switch.
- Inspect earlier requests as well as the one that alerted. After a downgrade, the edit surfaces only on the next Claude Fable 5.1 turn, so the responsible change may sit back at the switch.
- Fix it by sending the same `system` and `tools` wherever one model prefix-checks another's blocks, and by leaving thinking in place across the switch.